**Is `organization_id` always `org_`-prefixed?**

*Every Anthropic API I've used gives me `org_...` IDs, so my code assumes that for `organization_id`. The settings response broke it.*

The format depends on where the field appears in the Claude Compliance API. On Activity Feed, chat, and project records, `organization_id` has the `org_` prefix, the form most other Anthropic APIs use. The effective organization settings response is different: there `organization_id` is the bare UUID, equal to the `uuid` that List organizations returns.

Also note that `organization_id` is deprecated on chat and project records. Read `organization_uuid` on those records instead, which holds the same value as the organization's `uuid`.